One query that clearly calls for the Skill, one that must leave it inactive, and one that sits ambiguously in between: a test set for a Skill needs all three kinds. Authors are asked for 3–5 representative queries per Skill. Since effectiveness differs across models, the set is run on whichever of Haiku, Sonnet, and Opus the organization uses. This submission is the evaluation suite that enterprises should require for Agent Skills on Claude.